**Keeping Claude from running certain commands**

A platform engineer notices that Claude Code, while debugging a build, ran `ssh` to another machine and `curl` to download a file. He wants Claude to stay away from both commands in every teammate's session, without asking each developer to edit a personal configuration.

In Claude for Government, an administrator handles this with **Blocked shell commands**, in the **Claude Code** category of the **Config** page. The setting is a list of command names, such as `curl` or `ssh`. Claude Code applies them as deny rules for its Bash and PowerShell tools, so the same entries cover both shell tools. By default no commands are blocked. The settings reach the command-line tool after a member signs in, and while Claude Code is in early access the category appears only once the agency has access.